Two different things are called a service account when a pod uses Claude API Workload Identity Federation (WIF). One belongs to Kubernetes and appears in the token as `system:serviceaccount:<namespace>:<service-account>`. The other belongs to Anthropic and has an `svac_...` ID. The federation rule joins them, matching the Kubernetes identity and pointing `"target": {"type": "service_account", "service_account_id": "svac_..."}` at the Anthropic one. The pod's environment then carries both the Anthropic service account ID and the rule ID:

```yaml
- name: ANTHROPIC_SERVICE_ACCOUNT_ID
  value: svac_...
- name: ANTHROPIC_FEDERATION_RULE_ID
  value: fdrl_...
```